A contributor looking for a sample of the file-based format for Model Context Protocol proposals (SEPs) can study the proposal that introduced it, since that document was written as an example. The canonical instructions were put into both `docs/community/sep-guidelines.mdx` and `seps/README.md` by a single pull request, #1850. That pull request is the reference implementation of SEP-1850, PR-Based SEP Workflow, created 2025-11-20, whose Final text does not reflect protocol changes made after finalization.